**We applied the setup file from the Claude Console, so our team can already read Safety Cases in the bucket, correct?**

No. The setup file for customer-owned storage in Enterprise Frontier Safeguards (EFS, in beta) doesn't give your own team access to review or respond to Safety Cases in the Cloud Storage bucket. You grant that access yourself in Google Cloud IAM.

Scope the grants narrowly. Limit read access to `transcripts/`, `review-cases/`, `review-summaries/`, `review-notices/`, and `review-responses/` in the folder named after your Anthropic organization ID. Limit create access to `review-responses/`, the folder where your team writes its responses to cases.